A warehouse supervisor checks an inventory table each morning and suspects it sometimes shows yesterday's stock instead of today's. He wants to know how current the data really is. The timeliness assessment in the `/explore-data` skill, which ships in the data analyst plugin of Anthropic's knowledge-work-plugins repository, gives Claude four questions to ask about a table:

1. When was the table last updated?
2. What is the expected update frequency?
3. Is there a lag between event time and load time?
4. Are there gaps in the time series?

Event time is when something happened, such as a pallet arriving, and load time is when its record reached the table. A lag between the two could explain the supervisor's stale view. Timeliness is one of four areas in the skill's Quality Assessment Framework, alongside completeness, consistency and accuracy.